**`GlobOutput` in the TypeScript Agent SDK**

`GlobOutput` is what the `Glob` tool returns in the TypeScript Agent SDK. Its `filenames` array lists the file paths that match the glob pattern, sorted by modification time. Alongside it, `durationMs`, `numFiles` and `truncated` are always present. The remaining three fields are optional: `totalMatches` and `countIsComplete` require Claude Code v2.1.191 or later, and `stoppedByMessage` requires Claude Code v2.1.354 or later.

```typescript
type GlobOutput = {
  durationMs: number;
  numFiles: number;
  filenames: string[];
  truncated: boolean;
  stoppedByMessage?: boolean;
  totalMatches?: number;
  countIsComplete?: boolean;
};
```